# How to declare support for the MCP Events extension

Events is a Model Context Protocol (MCP) extension that lets a client subscribe to occurrences in an upstream system, such as a new email or a PagerDuty incident. It is defined by SEP-3415 (created 2026-10-05, status Final) for protocol revision `2026-07-28` and later. These steps follow the design as accepted in that proposal, and the current specification governs any later change.

**1. Use the identifier as a key.** Support is declared through Extension Negotiation. The string `io.modelcontextprotocol/events` goes into the `extensions` field of capabilities, and its value is the extension's settings object.

**2. On the server, return it from `server/discover`.**

```jsonc
{
  "result": {
    // Other response fields...
    "capabilities": {
      "extensions": {
        "io.modelcontextprotocol/events": {
          "listChanged": true,
        },
      },
    },
  },
}
```

**3. Decide on `listChanged`.** This optional boolean is the single member of the server's settings object, and it defaults to `false`. Set it to `true` when the server sends `notifications/events/list_changed`. A server that supports events but never sends that notification can map the identifier to `{}`.

**4. On the client, optionally declare the same identifier.** A client MAY show that it understands Events by placing the identifier, with an empty settings object, in its per-request capabilities. These travel in `params._meta` under the key `io.modelcontextprotocol/clientCapabilities`:

```jsonc
{
  // Other request fields...
  "params": {
    "_meta": {
      "io.modelcontextprotocol/clientCapabilities": {
        "extensions": {
          "io.modelcontextprotocol/events": {},
        },
      },
    },
  },
}
```

The two declarations differ in place and in content. The server's appears in the result of `server/discover` and can carry `listChanged`, while the client's rides on a request and is always an empty object.